**What works in an attached background session**

An attached Claude Code background session, meaning one you have opened in full from agent view, supports commands, keyboard shortcuts and features, with exceptions. A `/ship` or `/steward` watch doesn't start in a background session. On Linux, the `/desktop` command isn't available in a background session. Agent view is the research-preview screen that `claude agents` opens to list sessions that run without a terminal attached.